**My scheduled task got switched from Auto to Manual on its last run, so I figured it's now saved as Manual. Why does the switch happen again every run?**

The switch doesn't change what the task has saved. In Claude Desktop on third-party (3P), a scheduled task keeps its stored mode. When that mode is Auto and the task's model doesn't support Auto mode, each run switches to **Manual** again. This is the situation behind the message `Auto isn’t available for this task. Switched to Manual.`, which means Claude Code can't run Auto mode for the task. To run in Auto mode, pick a model that supports it and then pick **Auto**.